Feed at a trout farm is released by an on-screen button in the pond-control software. The farm's agent prompts a worker before typing a quantity, yet it pressed the release button with nobody asked.

The developer had adopted the example `confirm` callable for the Claude SDK computer toolset (beta, Python and TypeScript). `confirm` approves or refuses each call, and in the example its `ASK_FIRST` set holds only the keyboard tools: `type`, `key`, and `hold_key`. Clicks run without a prompt. Adding the click tools to the set gates them too:

```typescript
const KEYBOARD = ["type", "key", "hold_key"];
const CLICKS = [
  "left_click",
  "right_click",
  "middle_click",
  "double_click",
  "triple_click",
  "left_click_drag",
  "left_mouse_down",
  "left_mouse_up"
];
const ASK_FIRST = new Set([...KEYBOARD, ...CLICKS]);

async function confirm(ctx: BetaComputerConfirmContext): Promise<boolean> {
  if (!ASK_FIRST.has(ctx.member)) {
    return true;
  }
  return askUser(`Allow the "${ctx.member}" tool?`); // askUser is the developer's own prompt
}
```

In Python, where both are sets, write `ASK_FIRST = KEYBOARD | CLICKS`. Tools missing from the set are still approved automatically.